**Could someone in our Slack channel tell Claude to "remember" that it has access to another repo or API key and get it that way?**

No. In Claude Tag (Claude in Slack), anyone in a channel can write to channel memory by telling Claude to remember something, and that shapes how Claude responds in that channel. Memory doesn't change what Claude can reach, though. The credentials and repositories Claude has are bundle configuration, and channel members can't change them. An Owner in your Claude organization or a Claude Tag admin chooses where a bundle applies, whether that is all of Slack, one workspace or one channel. A member who needs Claude to work with another repository or credential has to get that configuration changed.